Each time a librarian at a city library presses "fix this import script", the Go backend rebuilds the assistant's model choice, instructions and tools from scratch. Managed Agents on Claude Platform splits that work in two. An agent is a reusable, versioned definition, created with `client.Beta.Agents.New`. A session is one run that references an agent that already exists, started with `client.Beta.Sessions.New`.

```go
// Setup, once
agent, err := client.Beta.Agents.New(ctx, anthropic.BetaAgentNewParams{
    Name:  "Catalog Helper",
    Model: anthropic.BetaManagedAgentsModelConfigParams{ID: "claude-opus-5-6"},
})
if err != nil {
    panic(err)
}

// Per button press
session, err := client.Beta.Sessions.New(ctx, anthropic.BetaSessionNewParams{
    Agent:         anthropic.BetaSessionNewParamsAgentUnion{OfString: anthropic.String(agent.ID)},
    EnvironmentID: environment.ID,
})
```

Here `environment` is an environment created earlier with `client.Beta.Environments.New`. In production, the library's backend stores the agent ID and keeps the create call in setup, out of the request path.